A first-year teacher has five minutes between classes to read the guide for a math quiz, and dense testing jargon would slow him down. The `k12-check-for-understanding` skill, part of Anthropic's `anthropics/k12-teacher-skills` repository, sets a writing style for exactly these fields. It tells Claude that "The prose fields are teacher notes, not assessment specs," meaning they are written for the person teaching, not as a description of how the test was designed.

Four rules follow. Each sentence holds one thought. Sentences stay under about 35 words. The student is the grammatical subject. The plain phrase comes first, and the technical term follows in parentheses, as in "the total number of equal parts (denominator)". He therefore meets the everyday wording before the formal vocabulary, and both appear on the page.